Halfway through a long Claude Code session, a data scientist at a Team-plan company adds an `apiKeyHelper` to her personal settings. A colleague watching over her shoulder asks whether that change just removed the guard that keeps her plugins away from the company's hooks and rules.

It did not. The guard is `sec-default`, a mod built into Claude Code. Once the machine's managed settings, the plan or the HIPAA mod has seated it, it stays seated until the session ends. A plan that reads differently at a later reload, whether because an `apiKeyHelper` appeared in a person's settings or because of another sign-in, does not unseat it. What can still change the seat mid-session is the organization's own `prependPlugins` list in managed settings, which decides at every reload. Cowork cloud sessions that ask their organization for managed settings are the one exception: there a list omitting the mod does not unseat it.